**Runbook review: deadlines for a failed EFS bucket**

A draft on-call runbook for Enterprise Frontier Safeguards (EFS, beta) reads:

> "If our customer-owned bucket fails, we have 72 hours to fix it. Anthropic keeps the Sealed Safety Data in its own storage meanwhile. Contact the account team only if the fix slips."

Sealed Safety Data is the encrypted set of prompts, responses, and model reasoning that Anthropic writes to the bucket. Each sentence of the draft needs a correction.

**The 72-hour figure isn't universal.** For an Amazon S3 bucket on Claude Platform, Anthropic deletes unwritten data about 72 hours after the request. For S3 on any other platform, deletion can come as early as about a day after the request. For Google Cloud Storage, the runbook should name about 46 hours from the request as the repair window and instruct staff to keep each workspace on that bucket. Otherwise the data can be lost. Retries there end by about 72 hours after the request, after which Anthropic deletes the data and nobody can recover it.

**No fallback destination exists.** Anthropic retries failed writes for a limited time and doesn't send the data to Anthropic-managed storage instead.

**Escalation comes first.** Staff should tell the Anthropic account team as soon as they notice a failure, because data that hasn't reached the bucket gets deleted.

**An earlier limit is missing.** On both S3 and Google Cloud Storage, requests to the workspace continue during a grace period of up to 24 hours, and Anthropic might refuse them afterward.